**Worked example: planning two Claude deployments in Microsoft Foundry**

A team has two workloads. The first is a summarizer that can use a Claude model offered under Azure hosting. The second is a research tool that needs a model hosted only on Anthropic. Since the hosting option is selected when each deployment is configured, the team plans the two separately.

**The summarizer.** Nothing about it requires Anthropic hosting, so the team picks "Hosted on Azure". Anthropic runs the service, with inference on Azure infrastructure. The team writes down what this means for data. Prompts and completions are processed on Azure, and retained content is stored there, including anything that Anthropic's safety systems flag for Anthropic's review. Safety classifier scores, identifiers, and usage and billing data are operational data with no prompts or completions in them, and those are kept outside Azure on Anthropic's systems.

**The research tool.** Its model requirement points to "Hosted on Anthropic", which includes all Claude models available on Microsoft Foundry and is the recommended option for workloads needing Anthropic-only models or features. Here the Anthropic-operated service runs inference on Anthropic infrastructure. The deployment type is Global Standard, because US Data Zone Standard is not offered with this option.

**The budget.** The finance contact asks where charges will appear. Claude usage in Foundry goes through the Azure Marketplace, measured in Claude Consumption Units, and the team manages those costs through its Azure subscription.